Developers who prefer Tailwind can take an existing agent skill, delete its guidance on composing CSS classes, and write in their own way of composing classes in Tailwind. What they end up with is tailored to their libraries while keeping the best practices they started from. Andrew Qu, Vercel's Chief of Software and builder of skills.sh, told Anthropic that people do this after pulling one particular skill into their repos: Anthropic's own front-end design skill.